An indie game studio reaches Claude through Google Cloud and wants an agent that updates its game's pages on online storefronts. The lead isn't sure whether the studio's variant of that service qualifies, or whether Claude Managed Agents could host the job.

The feature in question is Claude's browser use tool, `browser_toolset_20260801`. It is stable on both Google Cloud variants, Claude Models on Google Cloud (Anthropic managed) and Claude Models on Google Cloud (Google managed). It is equally stable on the Claude API, Amazon Bedrock, Amazon Bedrock (bedrock-runtime), Claude Platform on AWS, and Microsoft Foundry.

Claude Managed Agents is the exception: the tool isn't currently available there. The studio can stay on its Google Cloud setup, add the entry to `tools`, and run the browser calls in its own application.